Going beyond 25 charts in an initiation report means drawing on ten optional ones, numbers 19-27 and 35 (customer acquisition, unit economics and product roadmap among them), for a total of 26-35. The fixed 25 break down as seven for Valuation (28-34), seven for Financial Performance (02, 03, 04, 10, 11, 12, 14), seven for Company 101 (05-09, 15, 16), two for Competitive/Market (17, 18), and one each for Investment Summary (01) and Scenario Analysis (13). This numbering comes from Task 4 of the initiating-coverage skill in Anthropic's financial-services repository.